A lookup of a client's fund positions ended in a mismatch, and the advisor wants to see exactly what was asked and answered. Anthropic's Claude for Financial Advisors plugin preserves the way back. Every answer from CAISey, CAIS's assistant, ends with a link under members.caisgroup.com/caisey/ "for the full session transcript with citations and data visualizations". The file `providers/cais/ask-caisey.md` tells Claude to return the link's address whole under `sources:`, once for each thread, whatever status the read returns, in this form:

```
CAISey session: <the address>
```

A read that a skill makes without a dispatch puts it where that skill says a source link goes. The link is where the advisor finds what the thread said, with its citations, and the session ID in it is the only record of the thread the plugin keeps.